Before handing back a loaned laptop for the evening, Jonah wants everything Claude Code is running unattended shut down. His teammate Ana has a different wish on her machine: a fresh hosting process, with her long migration task left running.

Both use `claude daemon stop --any`, which acts on the supervisor, the process that hosts Claude Code background sessions (managed in agent view, in research preview):

```bash
claude daemon stop --any
claude daemon stop --any --keep-workers
```

Jonah runs the first form, which stops the supervisor process and the background sessions it hosts. Ana adds `--keep-workers`, which leaves background sessions running for the next supervisor to reconnect to; without that flag her migration would be stopped as well. Neither has to start the supervisor by hand afterward, because the next `claude agents` or `claude --bg` starts a fresh one.